Does the history of a memory cover only what your backend changed through the API? In Claude Managed Agents memory stores, currently a public beta, it also covers what the agent did during a session. The store appears in the session's container as a mounted directory, and a file write there is captured as an immutable snapshot. That snapshot is a memory version with `operation` set to `"modified"`, the same value that a host-side `memories.update` produces.